**A Cowork project I didn't create appeared in my list**

*My company runs Claude Desktop with its own model provider, and there's a Cowork project I never made. Can I edit it? If I delete it, does it just return?*

That is a ready-made project. An organization that deploys Claude Desktop with its own model provider can add such projects to your list. The copy belongs to you, so you may change, archive or delete it. Deletion is final: a deleted copy doesn't come back.

Editing has one consequence. Changes your organization makes later reach your copy only as long as you haven't changed its name, description or instructions. Once you alter any of those three, the organization's later updates no longer arrive.